**Is there anything for Claude that handles ocean freight tracking? I work at a small importer and spend half my morning checking where our boxes are.**

Yes. The Claude marketplace on claude.com lists a plugin called Terminal49, whose tagline is "Track ocean shipments and containers." Its listing is at https://claude.com/marketplace/plugins/terminal49, and that page has an "Add to Claude" link, which opens in a new tab, for adding the plugin to Claude. The plugin is aimed at the kind of work you describe: locating and following ocean shipments and the containers that carry them.